# Troubleshooting: a message removed in Slack is still in Claude Tag's record

**Situation.** Someone posted the wrong file in a Slack thread where Claude was working through Claude Tag. They deleted it, then sent `@Claude !restart`, expecting Anthropic's stored record of the thread to be cleared.

**Why the deletion didn't clear it.** Anthropic stores a session transcript for the work done in each thread, channel, or direct message. It contains the messages shown to Claude with their senders, attached files, prior versions of edited messages, material Claude retrieved (Slack search results, messages from channels it's in, connected-tool data), and all that Claude said and did. Once a message or file is in a transcript, editing or deleting it in Slack doesn't take it out. This covers everyone in the conversation: a guest's messages enter the transcript the same way and are held as your organization's data.

**Why the restart didn't clear it.** A session that Claude stops using is archived with its full transcript, not deleted. Archiving happens after `@Claude !restart`, after a thread's first message is deleted, and when Claude replaces a channel-level session following about an hour of quiet or about a day of age.

**What does remove it.** An archived session goes away when one of these happens:

1. The channel's or workspace's Claude Tag data is deleted.
2. A retention period for sessions deletes it.
3. It is deleted through the Compliance API.

**Waiting won't help by itself.** Without a retention period, a transcript stays until an action in Slack or in Claude admin settings deletes it. Memory, scopes, account links, and routines that haven't ended also stay until such an action.